**Q: When does the QuickDesign skill ask about resolution, and what are the options?**

It asks under two conditions together: the brief didn't specify a resolution, and the cost multiplier is at least 2x. In that case the QuickDesign skill, in anthropics/claude-plugins-community, has Claude ask "Render at which resolution?" and present three options.

The recommended choice is 1080p, described as standard for UGC reels, at ~480 credits per 12s segment. The 720p option is cheaper at ~360 credits; the skill says the quality loss is visible on large screens but fine for social-only use. Auto lets the Seedance video model pick based on the reference image's aspect, which is usually 1080p.